**How much YAML does this model need? A guide in three cases**

On a self-hosted Claude Managed Agents server, the file-only `models.settings` map (keyed by model ID, empty by default) edits or extends the built-in model catalog. The amount you write depends on the ID.

**Case 1: the model is already in the catalog.** List only the fields to change. The rest keep their built-in values.

**Case 2: the ID is a known model's ID, a hyphen, and more text.** You may omit `fast_supported`, and the `64000` default for `max_tokens` doesn't apply.

**Case 3: any other new ID.** `fast_supported` is required, and `max_tokens` falls back to `64000`. If the added or mapped ID doesn't start with a known model's ID, give it a price as well, since a session can't have a budget while any of its models is unpriced.

```yaml
models:
  settings:
    acme-sonnet:
      fast_supported: false
      effort_supported: true
      effort_levels: [low, medium, high]
      effort_default: medium
pricing:
  models:
    acme-sonnet:
      input: "3"
      output: "15"
```

The effort lines follow their own rule. Under `effort_supported: true`, `effort_levels` and `effort_default` are each required when the model lacks a built-in value. Levels come from `low`, `medium`, `high`, `xhigh`, and `max`, and the default must be one of those listed. Here, a session whose agent names no level runs at `medium`.

**Optional in every case: compaction.** A turn compacts its history at about 90% of the model's context window. To pick another point, add the ID under `compaction.triggers`, also file-only, with a token count of `50000` or more. Only models that support compaction can be named there.